**Can a resuming request fall back to another model?**

Not on the server when the Claude SDK is resuming automatically. In a turn that spans several requests under the Resumable Messages beta, the opening request is the only one able to fall back there. Moving the job to the SDK's fallback middleware isn't a workaround, since the middleware answers any request that enables Resumable Messages with an error. The mechanism to choose, wherever it is offered, is server-side fallback.